Claude's Google Docs, Google Sheets, and Google Slides connectors are separate from its Google Drive connector. They let Claude create new Docs, Sheets, and Slides files and edit files live in a pane beside the chat, while the user works in the same file at the same time. In Google Docs, Claude can also read and work with comments and suggestions. Searching, uploading, and sharing files remain the job of the Google Drive connector.